Ingrid's prompt filter keeps swallowing the results of Claude's scripts, and she is ready to upgrade Claude Code to stop it. The catch is that she has come to rely on the same filter to reject overly long logs coming out of those scripts.

In Code Mode, the experimental Claude Code feature in which Claude makes tool calls from JavaScript, versions before v2.1.328 can hand code output to a `UserPromptSubmit` hook as a prompt, and the hook can block it. On v2.1.328 or later, these hooks don't receive code output, even when an administrator sets them in managed settings. Updating therefore lets the output through, and it also ends any checking that the hook did on it. Ingrid should work in this order:

1. Move the output check to a `PostToolUse` hook.
2. Update Claude Code to v2.1.328 or later.